Claude's legal practice-area plugins number 12, with one plugin for each legal role. Anthropic's Claude changelog says that they package the tasks lawyers run most. The plugins sit on top of Claude's legal MCP connectors, the more than 20 links between Claude and legal software such as contract lifecycle systems, research platforms, document management and e-discovery tools.